An orchestrator setup on the Claude Platform, with Claude Fable 5 delegating to a single Claude Sonnet 5 worker, saved more on expensive runs than on typical ones. Anthropic measured this on 10 selected BrowseComp browsing problems that represent routine work with a long cost tail. On average the setup cost about half as much as Fable 5 alone. At the 90th percentile it cost about a third as much: $12 USD per run versus $33 USD. Its worst run cost $42 USD versus $84 USD, and the $84 USD solo run was also wrong. Delegated figures carry a band of about 20%.